A user may decline to fund measurement runs during a Claude API cost review and still want to know what each idea is worth. The `/claude-api cost-optimize` workflow leaves such changes unapplied and attaches their expected savings and published quality cost. A change that trades intelligence for cost, such as dropping a model tier, gets the same handling while its eval is missing. In both situations the lever is delivered as a proposal.